An editor of a student math newsletter plans to print machine-produced proofs and needs to trust any that are labeled solved. What happens when the solver cannot fix a hole?

Step 7 of the math-olympiad skill (anthropics/claude-plugins-official), called calibrated abstention, says that if 3 revise cycles all fail, the skill stops and admits it. A revise cycle is an attempt to repair a hole that a verifier found. The report has this form:

```
**Verdict**: no confident solution

**What was tried**: [approaches]
**What WAS proven**: [any lemma or partial result that survived verification]
**Where it breaks**: [the unfixed hole]
```

Guessing is prohibited, because the skill holds that a wrong confident answer is worse than an honest "couldn't solve it." The metric it cares about is conditional accuracy: whether it is right when it says "solved."